Refusing requests from unlisted addresses narrows the places where a leaked API key works. From November 5, 2026, an organization could set this up in the Claude Console, in beta, for requests to covered services. It added the addresses it wanted to allow as IPv4 or IPv6 addresses or as CIDR ranges, with a ceiling of 1,000 for the organization. The feature was the IP allowlist.